**Models where a mismatched thinking block can't merely be recorded**

An application that edits earlier turns and then replays later `thinking` blocks gets a 400 by default wherever the Claude API enforces its match between block and conversation. For some models every account is subject to that enforcement, with no mode that only records the mismatch: Claude Fable 5.2, Claude Mythos 5.2 and the 5.6 models. Claude Mythos 5.1 has enforcement as its default. The mechanism being enforced is called the preserved-thinking check.